**Q: Our team wants to push data into Zoom Quality Management, not just read it. I figured I could create evaluations with a POST. Is that how it works?**

Not according to the Zoom plugin's Quality Management reference in Anthropic's knowledge-work-plugins repository. All three operations that it lists under the Evaluations tag are GET requests. The one operation among its six that is not a GET belongs to the Interactions tag:

```
POST /qm/interactions
```

This call adds an interaction in the Zoom Quality Management API, and its operation ID is `Addinteraction`, with a lowercase "i". The same path, `/qm/interactions`, lists interactions when called with GET.